**When a turn limit ends a Claude Code goal**

A `/goal` condition can bound its own run with a clause like `or stop after 20 turns`. Hitting that limit or exit ends the goal, possibly with work still left over. Check the reason shown below the terminal notice for the outstanding items, then run `/goal` once more with a fresh limit if you want Claude to continue. The notice that marks this kind of ending reads `Goal ended by its own stop rule`.